**Q: Accor has so many brands that I lose track. How does the ALL Accor plugin's listing sort them by kind of trip?**

The Claude marketplace listing for ALL Accor, the plugin for searching and booking Accor hotels, places its named brands in four groups. For a practical city break it points to ibis and ibis Styles. Novotel and Mercure are its brands for a comfortable stay. A lifestyle experience is matched with Mama Shelter, JO&JOE, Tribe and 25hours. The largest group is the luxury escape, with five brands: Sofitel, Fairmont, Raffles, Orient Express and Banyan Tree. These labels are the listing's own descriptions of the brands.